**`CF_REGION` as the root fix for the region leak**

`CF_REGION` is a non-exported internal Makefile variable in `anthropics/riv2025-long-horizon-coding-agent-demo`. LEARNINGS.md lists, as a root fix still needed, using it instead of `$(AWS_REGION)` when building the runtime env var block, which isolates the runtime's region from the shell environment:

```makefile
"AWS_REGION": "$(CF_REGION)"
```

The immediate fix for a wrong shell `AWS_REGION` leaking into the runtime is to pass the region explicitly, or to run `unset AWS_REGION` first so the Makefile's `?=` default takes effect:

```bash
make update-runtime-env AWS_REGION=<REGION>
```